**Tidy-minded operator here. While reverting an upgrade of self-hosted Claude Managed Agents, should I clear out the `wag` credentials and their vaults and rebuild them afterward?**

Don't clear them out. Before the rollback you save the API's record of each active `wag` credential, the credential type for workload authorization grants (beta). Each credential whose record you saved stays in place during the rollback, and so does its vault. The rule holds even when an error message says to delete the credential; don't act on that message. Deleting or archiving a `wag` credential or its vault has a real cost, since running sessions then call the MCP server with another credential or with none.